The Sourcegraph plugin for Claude Code works by connecting to the user's own Sourcegraph instance via MCP. Once that link is in place, its marketplace listing says, the user has access to semantic search, keyword/regex search, commit and diff history, symbol navigation, reference tracing and Sourcegraph's Deep Search. All six capabilities are available without leaving the terminal in which Claude Code runs.